You.com offers all-in-one access to what Anthropic's customer story calls the latest and most powerful large language models (LLMs), including Claude. The story said this offering helped fuel the company's growth, with revenue up by 1000% "since January." It presents multi-model access as something that helped drive the growth, and the "since January" period is measured from the time the story was written.